# How an authorization server identifies the user in Enterprise Managed Auth

Enterprise Managed Auth (EMA), available on Claude Team and Enterprise plans, lets Claude connect an organization's users to an MCP connector without an OAuth consent screen. Claude sends the connector's authorization server a signed JWT called an identity assertion. After validating it, the server has to decide which account it refers to.

The search has a fixed boundary. Each assertion resolves to one workspace, meaning the customer's tenant in the connector's product. Only members of that workspace are candidates, and the access token is valid for that workspace alone.

The `iss` claim determines how to search. A Claude issuer URL has the exact host `identity.anthropic.com`.

| Assertion kind | Lookup key |
| --- | --- |
| Identity provider-issued | `iss` and `sub` together |
| Claude-issued | `email` |

For identity provider-issued assertions, the pair works because the ID-JAG format (Identity Assertion JWT Authorization Grant) requires `sub` to equal the subject that the product receives when the same person signs in through SSO.

In a Claude-issued assertion, `sub` is opaque and storing it is optional. The `email` claim holds the Claude account address of a current member of the issuer's Claude organization. The server compares the full address without regard to letter case, leaving dots and plus tags intact. When no member has the address, the server rejects the request, or creates the user only if the workspace has verified that domain with the service.

Matching on `email` has a precondition: the service has verified that user's address, or the address is on a domain the workspace has verified. Issuer URLs aren't secret, and an identity provider's operator can put any address in `email`. Someone could therefore register another customer's issuer URL, or their own identity provider, in a workspace they control.